**Stored names and CMEK: does dropping one entry count as a refresh?**

*Our organization uses a customer-managed encryption key. After a rename on GitHub, I removed an unrelated repo from a Claude Tag Bundle's list.*

For your organization, it doesn't. A Bundle stores each repository's name as of the last change to the list holding it, and that stored name affects when the Claude Tag API (beta, Claude Enterprise organizations only) accepts a former name. A request that only removes entries leaves stored names alone if the organization uses, might use, or couldn't be checked for a customer-managed encryption key (CMEK). The same holds for removal-only requests from an organization that stores data outside the US. A request that changes nothing never updates stored names, whatever the organization.